**Once a form exists, does the Tally plugin for Claude have tools for rearranging or deleting parts of it, or can it only add things?**

It has tools named for moving and removing as well as for adding. The Tally plugin's listing in the Claude marketplace includes five tools with "blocks" in the name: `create_blocks`, `configure_blocks`, `list_blocks`, `move_blocks` and `remove_blocks`. Pages have two tools, `remove_pages` and `reposition_pages`. Questions have a matching pair, `remove_questions` and `reposition_questions`. Each of the three groups therefore has one tool for removal and one for changing position, with blocks using the verb "move" while pages and questions use "reposition".